Leah ran protein jobs through Modal and NVIDIA BioNeMo NIM from the standalone Claude Science app, and installed packages from her institute's mirror. After adding her projects to Claude, none of those links work, and she worries her Modal setup is gone.

These connections don't come over automatically, but she can set them up again. The Claude Directory has a new Modal plugin at claude.ai/directory/modal, and she keeps her Modal account, images and data. The directory also has a new plugin for NVIDIA BioNeMo NIM. Package mirror settings saved on her computer stay behind too. She can use a package mirror in the virtual machine on her own computer, which is where code runs by default on a Mac or Windows PC through the Claude desktop app.